The local development tunnel for a Zoom App is covered by step 5 of the Zoom Apps SDK 5-Minute Preflight Runbook, in the partner-built Zoom plugin of the anthropics/knowledge-work-plugins repository. The runbook gives two instructions. The tunnel should be a stable HTTPS tunnel, with ngrok or an equivalent tool named as the option. The app's Marketplace config must also be updated whenever the tunnel URL changes.